A warehouse assistant in PHP asks `claude-opus-5-6` about the stock of item A-100, gives it tools, and streams the response. It must fail loudly if the stream is cut short and print the output token count otherwise. With Anthropic's PHP SDK v0.5.0 or newer, the script looks like this:

```php
$stream = $client->messages->createStream(model: 'claude-opus-5-6', maxTokens: 64000, tools: $tools, messages: [['role' => 'user', 'content' => 'Check the stock level of item A-100']]);
$accumulator = MessageAccumulator::forMessages();
foreach ($stream as $event) { $accumulator->accumulate($event); }
if (!$accumulator->isComplete()) { throw new RuntimeException('The stream ended early'); }
$message = $accumulator->message();
echo $message->usage->outputTokens, "\n";
```

The class doing the assembly is `Anthropic\Lib\Streaming\MessageAccumulator`. It parses tool input too, leaving it empty when the JSON is invalid.